For a final test of upload blocking, a brewery's developer dropped a `.txt` file of forbidden recipe notes into a Claude chat seconds after enabling enforcement. It went straight through.

The test had two flaws. File checks (beta) in Inference hooks, where a Claude Enterprise organization's AI security server allows or denies uploads, should be verified about a minute after enforcement begins. Plain text and code files are also poor samples, because they might get no file check.

A sound test waits that minute, then uploads in a claude.ai chat one file of another type that the rules deny. The file should be refused, and the server's records should show the deny. If it still passes, the developer reviews **Recent errors**, the rules, **Enforce verdicts**, **Mode**, **Requests inspected (%)**, and **Who is inspected**.